**`continue_conversation=True` in `send_query`**

`continue_conversation=True` turns a `send_query` call into a follow-up turn of the same conversation. `send_query` is the async Python function in the Claude Cookbook's `observability_agent/agent.py` module, which wraps a Claude Agent SDK agent for GitHub CI monitoring in the notebook "The observability agent" (September 12, 2025). The argument goes on the later call.

```python
from observability_agent.agent import send_query

result1 = await send_query("What's the current CI status for facebook/react?")
result2 = await send_query(
    "Are there any flaky tests in the recent failures? You can only make one tool call.",
    continue_conversation=True,
)
```